A developer who maintains a recipe-suggestion app upgrades the Anthropic SDK and compares outgoing requests before and after. The `X-Api-Key` header has vanished, and she wonders whether the new release forgot her credentials.

The key is still being sent. In the SDK and `ant` CLI versions that use Claude API version `2026-10-21`, the API key travels as a bearer token, which means it follows the word `Bearer` in the `Authorization` header:

```text
# Before
X-Api-Key: <key>

# After
Authorization: Bearer <key>
```

The Claude API accepts a key in either header, so her requests authenticate in the new form just as they did in the old one. The change matters for anything that depends on the old header name, such as a proxy or gateway between her app and the API, or code in the app that reads `X-Api-Key`.